Didit's MCP (Model Context Protocol) server includes five compliance tools among those shown in its Claude marketplace listing. Didit is the plugin described there as a way to verify identities, screen for fraud and monitor transactions in natural language. The five compliance tool names share the prefix `didit_compliance_`:

```
didit_compliance_check_workflow
didit_compliance_generate_workflow
didit_compliance_interview_next
didit_compliance_profile_set
didit_compliance_requirements
```